Claude Fable 5.2 costs $8 per million input tokens and $40 per million output tokens, below the $10 and $50 charged for Claude Mythos 5. Its knowledge cutoff is also later, June 2026 against January 2026. The two models match on a 1M-token context window, 128K max output, always-on adaptive thinking (the model decides how much to think), and a default effort of `high`.